Four questions decide whether an LLM eval is sound: are the questions right, is the scaffolding right, are cost and latency measured correctly, and is the scoring right? They correspond to task design, harness design, metrics hygiene and grader design. Answering them means reading the real code, configuration and data, because the README alone is not enough. Claude receives these four groups of checks as instructions in `references/audit.md`, the Phase 1 checklist of Anthropic's eval-audit-and-sweep skill.